At a manufacturing company, two teams report that Claude Code can't connect. The firmware team's network sends all outside traffic through a corporate proxy. The platform team is supposed to send model requests through an in-house relay. Dana, the sysadmin, needs the right setting for each.

Claude Code uses a different environment variable for each arrangement. Behind a corporate proxy, `HTTPS_PROXY` must be set before Claude Code is launched:

```bash
export HTTPS_PROXY=https://proxy.example.com:8080
claude
```

When routing through an LLM gateway or relay, `ANTHROPIC_BASE_URL` is set to its address, and Claude Code sends model requests there instead of to `api.anthropic.com`:

```bash
export ANTHROPIC_BASE_URL=https://llm-gateway.example.com
claude
```

The addresses above are placeholders for Dana's real ones. A leftover `ANTHROPIC_BASE_URL` pointing at a local gateway that is no longer running produces `Connection refused`.